Making GitHub Actions a registered OIDC identity provider in a Claude Platform organization takes three values: a name such as `github-actions`, the issuer URL, and JWKS discovery as the way Anthropic fetches signing keys. The result is a Workload Identity Federation issuer with an `fdis_...` ID. In the Anthropic Python SDK, authenticated with an `org:admin` token, the method that accepts these values is `client.organization.federation.issuers.create`.

```python
import anthropic

client = anthropic.Anthropic()
issuer = client.organization.federation.issuers.create(
    name="github-actions",
    issuer_url="https://token.actions.githubusercontent.com",
    jwks={"type": "discovery"},
)
print(f"issuer_url: {issuer.issuer_url}")
```